Styling visuals, compiling a debrief, finding where a candidate stands, setting up the connection, preparing a morning brief and showing an interview calendar are six jobs that each have a named skill in the Greenhouse plugin on the Claude marketplace. In that order, the listed skills are brand, candidate-debrief, candidate-status, configure, daily-brief and interview-week.